**Q: I hit my plan's usage limit in Claude Code in the middle of a task. A coworker mentioned some command for continuing, but I can't find it. What am I missing?**

Your coworker likely means `/usage-credits`. Usage credits let you keep working past your plan's usage limit, and that command is how you manage them from Claude Code. Sign in with your claude.ai subscription through `/login` first, then run it:

```text
/login
/usage-credits
```

There are two reasons you might not see it. The command isn't available with API key authentication, so check how you're signed in. It can also be missing if your organization can't turn on usage credits.